An esports site measures how long its match-recap batches sit blocked on funds, starting a timer at each pause and stopping it at each resume. A few timers run forever, and pressing Stop on a blocked batch yields no acknowledgement.

The batches are dynamic workflow runs in Claude Managed Agents (beta), groups of threads the agent starts for many-piece work. A run that ends while paused gets `workflow_run.status_ended` with no `status_running` before it, so stop the timer on that event too. Such endings happen because a pause might not stop the run's lifetime (24 hours by default) from passing, and a run left paused can end with `timeout_error`.

The silent Stop is expected. An interrupt during a budget pause ends no run, and because the runs are already paused, no second `workflow_run.status_idle` follows.